The Revolut X plugin for Claude lists five tools for balances and orders:

- `revx_get_balances`
- `revx_get_active_orders`
- `revx_get_historical_orders`
- `revx_get_order`
- `revx_get_order_fills`

They correspond to the account lookups described in the plugin's Claude marketplace listing: the signed-in user's exchange balances, working and finished orders, and a single order with its fills. None of them places, replaces or cancels an order.